A prompt without any examples can get them from Claude, which automatically creates synthetic inputs and drafts outputs for them; Anthropic calls this Claude-driven example generation. Developers can also add examples as clear input/output pairs, or edit ones they already have, in a structured format within the Workbench. Anthropic introduced these abilities in October 2024 as example management in the Anthropic Console.